Pilots at a drone survey company dictate post-flight notes, and a Rust service should file each note as a small record. The developer would rather write the record's layout directly as JSON than derive it from a struct.

Claude Platform's structured outputs make Claude's response follow a JSON schema sent with the request. In the Claude Rust SDK, she writes the schema with the `json!` macro from `serde_json` and passes it to `JsonOutputFormat::new()`. The resulting format attaches to the request builder through `.output_config(OutputConfig::new().format(format))`.

```rust
use anthropic::types::messages::{JsonOutputFormat, MessageCreateParams, MessageParam, Model, OutputConfig};
use serde_json::json;

let format = JsonOutputFormat::new(json!({
    "type": "object",
    "properties": {
        "drone": { "type": "string" },
        "needs_repair": { "type": "boolean" },
    },
    "required": ["drone", "needs_repair"],
    "additionalProperties": false,
}));

let params = MessageCreateParams::builder()
    .model(Model::ClaudeOpus5_6)
    .max_tokens(1024)
    .messages([MessageParam::user("File this note: Falcon 3 has a cracked rotor.")])
    .output_config(OutputConfig::new().format(format))
    .build();
```

If she nests further objects later, each one needs `additionalProperties` set to `false` as well.